**Q: My Shopify order total never matches what Shopify pays out. That means there's a mistake in my books, right?**

Not on that evidence. The month-end-prep skill in Anthropic's Small Business plugin describes this mismatch as a trap. An order, its payout and its fees all land on different dates and in different amounts. Gross order value compared against a net payout will therefore never tie, and the difference is not an error. The skill treats Shopify settlement reconciliation as a first-class leg of the month-end close and calls it a common source of unexplained gaps. It accounts for the difference between orders and payouts as fees and refunds, which it pulls separately.